**Q: What must a Claude Approvals classifier's `def.yml` contain? My question for the model is really long, so I need the size limits too.**

The file can be up to 64 KiB. It requires:

- `version`: `1`, as a bare number
- `description`: one line, up to 1,000 characters
- `model`: the Claude model that answers
- `prompt`: the question, unless you use `prompt.md`

For a long question, save it as `prompt.md` beside `def.yml`. That file can be up to 512 KiB.

Four keys are optional: `outputs` (a map of output names to their types and values), `inputs` (a map of input names that a rule can set), `tools` (a list), and `budget` (`{ time, cost }`). Claude Approvals is in public beta for organizations on Team and Enterprise plans.